Account policies in Zoom Phone are handled one policy type at a time: a GET on `/phone/policies/{policyType}` returns the details (`GetAccountPolicyDetails`) and a PATCH on it updates the policy (`updateAccountPolicy`). Phone account settings need no path parameter, since GET `/phone/settings` reads them (`phoneSetting`) and PATCH `/phone/settings` changes them (`updatePhoneSettings`). Both pairs belong to the Settings tag in the Phone API reference that ships with the partner-built Zoom plugin in anthropics/knowledge-work-plugins.